An IT administrator at a publishing house opens the **Cloud environments** admin page on claude.ai, planning to let Claude Code cloud sessions run on the company's servers. She looks for a way to add an environment and finds no button for it.

A setting is still off. Creating a Claude Code self-hosted environment, which runs cloud sessions on infrastructure the organization operates, first requires **Allow self-hosted environments** to be turned on. The **New** button stays hidden until that happens. The setting is on the same page, https://claude.ai/admin-settings/cloud-environments, and an Owner has to turn it on.

If she holds the Owner role, she enables it herself. Otherwise an Owner does it, and that person can also create the environment and hand her its secret. The feature is in public beta on Team and Enterprise plans.